A developer building a customer-support chatbot prefers that her verification code work out its own proofs about the organization's Access Transparency records from raw hashes. She needs somewhere to download them.

Hash tiles serve this purpose. The transparency log, in beta for eligible Access Transparency customers, follows C2SP tlog-tiles, an open specification for serving a log as signed checkpoints plus cacheable tiles of hashes and entries. Clients of that format compute proofs themselves, using hash tiles as the unit.

The Compliance API path is:

`GET /v1/compliance/transparency_log/tile/{level}/{index}`

The response is binary, with content type `application/octet-stream`, so a JSON parser does not apply. The body is a run of SHA-256 hashes placed end to end, and her code splits it into 32-byte pieces.